Finding a receipt for a Xero expense follows a fixed order: the document first, the receipts folder second, the owner last. Expense documents above the attention threshold whose `has_attachments` value is true are marked "receipt on file (Xero)," while false triggers the fallbacks. Payments taken directly from the bank feed without a bill, called spend-money transactions, offer nothing to attach a receipt to, so they get the treatment of an unattached QuickBooks expense. The document check comes ahead of the Step 5 folder scan in Anthropic's month-end-prep skill, part of the Small Business plugin.